**Decision guide: is fallback credit available for your deployment?**

Fallback credit is a beta feature for applications that retry a refused Claude request on another model. It keeps the application from paying a second time to cache the conversation. Check three things before planning around it.

*Is your model supported?* The supported model IDs are:

- Fable: `claude-fable-5-2`, `claude-fable-5-1`, `claude-fable-5`
- Mythos: `claude-mythos-5-2`, `claude-mythos-5-1`
- Opus: `claude-opus-5-6`, `claude-opus-5-5`, `claude-opus-5`
- Sonnet: `claude-sonnet-5-6`, `claude-sonnet-5-5`

*Is your platform covered?* The feature is offered, in beta everywhere, on the Claude API, Claude Platform on AWS, Amazon Bedrock, Amazon Bedrock (bedrock-runtime), Microsoft Foundry, and Claude Models on Google Cloud in both its Anthropic managed and Google managed forms. One platform difference concerns the credit token, the value that a refusal supplies and a retry redeems. Amazon Bedrock, including bedrock-runtime, and Claude Models on Google Cloud (Google managed) have no workspaces, so there the token is tied to your caller identity.

*Can you send the beta on the original requests?* The header value is `fallback-credit-2026-07-01`. A token is attached to a refusal only if the refused request itself carried that beta. Adding it at retry time alone is too late, so it belongs on every request that has a chance of being refused.

If all three answers are yes, price is no obstacle, because the credit carries no fee. A credited retry bills the tokens that the refused request read from cache at the fallback model's cache read price, and bills the rest at standard model prices.